**An inconclusive review gets rejected**

Two reviewers at a translation agency's Claude-powered portal couldn't agree about some conversations that Anthropic had flagged. Their internal tool passed the label "undetermined" along as the category, and the request came back with a 400.

The request was a response to a Safety Case, Anthropic's notice about flagged messages, sent through the Safety Cases API (beta, part of the Compliance API). Two values return a 400 error in `policy_categories`: `undetermined` and `benign`. That field is for categories the team confirmed alongside a `violation` determination, with `other` available when none fits.

The reviewers need to settle on a `determination` of `violation` or `no_violation` within 7 calendar days of the case's `created_at`. For `no_violation`, the tool omits `policy_categories` or sends an empty list. The developer can also filter out both rejected values before the request leaves the tool.